When a user asks for a poster, a piece of art, a design or some other static piece, Anthropic's anthropics/skills repository on GitHub has a skill whose description names exactly those requests as the time to use it. Its stated purpose is to "Create beautiful visual art in .png and .pdf documents using design philosophy." The skill is named canvas-design, and its instructions for Claude are in the file `skills/canvas-design/SKILL.md`.